Which cases belong in a test plan for choice prompts? A QA engineer at a recipe app faces that question. Her team's Model Context Protocol (MCP) client shows radio buttons and checkboxes, and so far only one happy path is tested.

The validations in MCP proposal SEP-1330 (created 2025-08-11, now Final), which reworked enum schemas for elicitation (asking the user to make a selection), give her a ready grid. They covered five kinds of schema: legacy titled single selection, untitled single selection, titled single selection, untitled multiple selection and titled multiple selection. "Titled" means that each value carries a display name, and the legacy form supplies those names through `enumNames`. Each kind was tested with a correct selection and an incorrect selection.

Following that pattern gives her ten cases. She confirms the exact schema shapes in the current MCP specification, since SEP-1330 does not reflect changes made after finalization.